A weekly-newsletter service wants up-to-date account details for subscribers who joined with Claude, and its workaround is to push them through the login screen over and over.

The `offline_access` scope of signing in with Claude (beta) addresses this. It gives the app a refresh token that represents the other requested scopes, and the app refreshes when it needs a current ID token. There is a setup step first. An app created for sign-in starts with `openid`, `email`, and `profile` turned on, so the developer must open the app's **Permissions** tab and turn on **Offline access** before requesting the scope:

```
openid email offline_access
```

The token response includes `refresh_token` only when the sign-in included `offline_access`. Each refresh replaces that token, and the old one stops working with no grace period.